**When a memory changed, and who changed it**

To learn who last changed a memory (a text document in a memory store), follow `memory_version_id` to the memory version it references and read that version's `created_by` field. The timing is available directly from the `anthropic_beta_memory` data source in the Anthropic Terraform provider as two RFC 3339 timestamps. The time of the last change is `updated_at`, and the creation time is `created_at`.